# How to Prepare ASM Data for LIMS Import

A LIMS (laboratory information management system) takes flat tables, whereas ASM data is nested JSON. These steps follow the flattening guide of the instrument-data-to-allotrope skill in the bio-research plugin of anthropics/knowledge-work-plugins.

**1. Produce the CSV.** The guide supplies `flatten_asm(asm_dict, technique="cell-counting")`, a Python function built on `json` and `pandas`. Give it parsed ASM JSON plus the ASM technique type, and it returns a DataFrame in which every measurement occupies a single row. With the function defined, the guide's usage pattern reads the file, flattens it and saves the table:

```python
import json
import pandas as pd

with open("asm_output.json") as f:
    asm = json.load(f)

df = flatten_asm(asm, "cell-counting")
df.to_csv("flattened_output.csv", index=False)
```

**2. Consult the standard columns for the technique.** The guide lists a column set per technique. For qPCR data it gives twelve columns:

```
sample_id, target_name, well_position, ct_value, ct_mean, ct_sd,
quantity, quantity_unit, amplification_efficiency,
analyst, measurement_datetime, instrument_serial_number
```

**3. Align the headers.** Column names in the file should match the field names in the LIMS schema.

**4. Check the timestamps.** The guide advises ISO 8601 date format, as in `2024-01-15T10:30:00Z` from its cell-counting example.

**5. Verify the sample IDs.** Each one should match a sample identifier that already exists in the LIMS.

**6. Confirm how units are expected.** Find out whether the LIMS wants units in separate columns, as the qPCR set does with `quantity` and `quantity_unit`, or embedded in the values themselves.